**`cma` is the sandboxes' namespace, not the one to bind in Vault**

On Kubernetes, the namespace `cma` belongs to the sandboxes of self-hosted Claude Managed Agents, and a HashiCorp Vault Kubernetes role for the server should not be bound to it. The correct binding names the namespace and service account of the server itself, since the server presents its pod's service account token at login. This applies to a Kubernetes install of your own whose server pod has such a token, where `secret_store` uses the `kubernetes` method, as in `kubernetes: { role: cma-server }`.